**Where `delivery_health` comes from on Claude Platform**

*A coworker mentioned `delivery_health` while we were discussing Claude tracing. Is that a span attribute?*

It is documented as a response field. `delivery_health` appears in responses from Claude Platform's telemetry destinations API, the API for managing the destinations used by OpenTelemetry API tracing. A second response field, `state`, comes from the same API. To see how both are defined, open the destinations reference, which lives under the `api/beta/organization` path of the docs: `https://platform.claude.com/docs/en/api/beta/organization/telemetry_destinations.md`. Note the `beta` segment in that path. Span attributes are a separate subject with their own reference at `https://platform.claude.com/docs/en/api/opentelemetry/spans.md`.